**`claude_code_review_enabled` and `claude_code_review_tips_enabled`**

`claude_code_review_enabled` is the Claude Compliance API boolean for the admin setting "Allow code review". It reports whether Claude can review the organization's pull requests through Code Review. When it is false, members can still start reviews from Claude Code. `claude_code_review_tips_enabled`, labeled "Show tips on pull requests", reports whether Claude adds tips about Code Review to pull requests. Both settings are part of the response to GET `/v1/compliance/organizations/{organization_id}/settings`.